**Wording a help message about a refused request**

An esports league runs a small helper that tells staff why Claude couldn't reach a site. Whenever it finds a matching deny rule, it replies, "This site is banned outright." The developer wonders whether that sentence is always accurate.

It might not be. The helper reads domain entries, the allow and block rules in a Claude Tag Bundle, through the Claude Tag API, a beta for Claude Enterprise organizations only. An entry that requires approval is read-only, appears as a block entry, and refuses requests just as one does. The response has no field that separates it from other read-only block entries.

When `action` is `{"type": "block"}` and `read_only` is `true`, the helper can't know which kind it has. A more accurate message says that the request was refused and that the rule may be one that requires approval.